**Q: I'm new to Entra admin work. One Claude user reports AADSTS50076 and another reports AADSTS50158 on the Microsoft 365 connector. Are these the same problem?**

They're different Conditional Access outcomes. `AADSTS50076` means that a policy required multi-factor authentication (MFA) on a server-side request, one that Claude's servers make on the member's behalf. Having the member disconnect and reconnect Microsoft 365 clears it. If it keeps happening, consult the Microsoft 365 connector security guide.

`AADSTS50158` means that a policy required an external security check, such as a third-party MFA provider or terms of use. To see which policy asked for it, open the failed entry under User sign-ins (non-interactive) in the Microsoft Entra admin center. Its Conditional Access tab can show the policy.